# Decision guide: three choices in a Claude Code Base Action step

A workflow step that uses `anthropics/claude-code-base-action@beta` runs Claude Code in GitHub Actions. Three choices shape the step, and two of them are made in `claude_args`, the input that passes arguments directly to the Claude CLI.

## How will the step authenticate?

- With an Anthropic API key or an OAuth token, use the direct Anthropic API. This is the default.
- To reach Claude through Amazon Bedrock or Google Vertex AI, set up OIDC authentication, the only kind that those two providers use with this action.

These are the three methods under "Using Cloud Providers" in the action's README. Its inputs table also has a `use_foundry` input for Microsoft Foundry with OIDC authentication.

## Where will the MCP configuration live?

MCP configuration declares the servers whose tools Claude can use. Both options go through the `--mcp-config` flag.

- To keep it in a JSON file, pass the path: `--mcp-config "path/to/mcp-config.json"`.
- To keep it in the workflow itself, pass the JSON as a string:

```yaml
claude_args: >-
  --mcp-config '{"mcpServers":{"server-name":{"command":"node","args":["./server.js"],"env":{"API_KEY":"your-api-key"}}}}'
```

## How will later steps read the output?

- When automation needs typed values, the README recommends adding `--json-schema` to `claude_args` and reading `steps.<id>.outputs.structured_output`, in preference to parsing the full execution log.
- The log remains available at the path in the `execution_file` output. The README's PR review example parses it to obtain a markdown review.